A front-end developer has two frustrations. Long browser chores keep her staring at the screen when she would rather be writing code, and checking each change to her site means switching windows to click through it herself.

Claude in Chrome addresses both. It runs tasks in the background: she starts a workflow, moves on, and Claude completes it while she focuses elsewhere. It also works with Claude Code, which connects development workflows to Chrome. Anthropic describes this pairing as a partner that tests and iterates with the developer, and it recommends reaching Claude in Chrome through Claude Code when the user is building the site being tested, which is her case.